**When is "Your own CA" the right pick for a Claude Enterprise MCP tunnel?**

Choose it when the deployment can't have a setup token or can't have access to `api.anthropic.com`. A setup token is the Owner-created credential that lets the stack's setup component add a certificate authority (CA) to the tunnel through the beta tunnel certificate API. With **Your own CA**, you create the CA yourself.

Its key is in the deployment, which is the trade-off. The rule is to take the first option that fits, and **Your own server certificate** comes earlier: use that one if the CA key must stay out of the deployment, or if you deploy with `kubectl apply` or Kustomize.